**Mapping fail closed and fail open to Inference hooks labels**

Fail closed means halting inference whenever your AI security server can't deliver its allow or deny verdict, and the label for it is **Block the request**. Fail open means sending the request on to the model uninspected, labeled **Allow the request**. A remaining choice, **Shadow mode**, serves rollout and isn't a policy for failures. All three are picked from one place in Claude Enterprise Inference hooks: the **Mode** dropdown under **Failure handling**.